# Why changes and values go missing in a running Claude Code mod

A mod can load and run correctly in Claude Code and still appear to forget things. Four mechanisms explain common cases.

The first concerns which files are executing. When a plugin was copied at install, Claude Code runs the copy, so editing the original source changes nothing that the session sees. During development, point `--plugin-dir` at the working copy:

```bash
claude --plugin-dir ./first-mod
```

The second concerns the module's own variables. Every reload of the module initializes its module-level variables afresh. A counter or flag that has to outlast a reload should be held in `$.state` or `$.store`.

The third concerns session commands. `/clear`, `/resume` and `/branch` each return `$.state` to its defaults, and none of them causes `session.start` to fire a second time. The visible result is a value that resets, or a saved value that is replaced by its default. The place to load the saved value again is a `classic.SessionStart` hook.

The fourth concerns settings. A `settings.read` hook supplies values when Claude Code reads its settings, but two kinds of value have no effect when delivered this way. Permission rules returned from the hook aren't checked on tool calls, and `env` entries returned from it never become environment variables. A settings file works for both. For environment variables alone, `$.env.set` is the other option.